One telecom technician belongs to both the Field and Contractors groups. The cable-mapping plugin is hidden for Contractors and preinstalled for Field, and the developer who configured it expected the stricter rule to win. The technician has the plugin anyway.

This is how installation settings resolve in the Claude Enterprise Plugins API. An organization-owned plugin can hold an organization-wide setting plus one setting for each role-based access control group. A member in no group that holds a setting receives the organization-wide value. A member in one or more such groups receives the most permissive of those groups' settings instead, ranked `required`, `auto_install`, `available`, `not_available`.

Field's `auto_install` outranks Contractors' `not_available`, so the plugin is installed and removable. The developer can review the settings with `GET /v1/organizations/plugins/{plugin_id}/installation_settings` and an Enterprise Admin API key (`read:plugins` is accepted).